**Telling apart HTTP 400 errors from the beta Connectors API**

The HTTP status alone does not distinguish the four documented errors of the Claude Platform's beta Connectors API, because every one of them returns 400. The `error_code` value does, and it also appears inside the error's `details` object. `BetaTooManyConnectorsErrorDetails` carries `too_many_connectors`, `BetaConnectorUnavailableErrorDetails` carries `connector_unavailable`, `BetaConnectorRequiresSetupErrorDetails` carries `connector_requires_setup`, and `BetaConnectorPreviouslyRemovedErrorDetails` carries `connector_previously_removed`. The details object for the first of these looks like this:

```json
{"error_code": "too_many_connectors"}
```